**New to this! Which picture formats does Claude read, and can it watch an animated GIF?**

Claude's vision feature supports four image formats, each with a media type that goes in the `media_type` field of a base64 image source:

- JPEG: `image/jpeg`
- PNG: `image/png`
- GIF: `image/gif`
- WebP: `image/webp`

Although GIF is on the list, animation is unsupported. Only the first frame of an animated image is used, so a question about what happens later in the clip can't be answered from that file. To show several moments, export the frames you care about as still images and send them as multiple `image` blocks in one request, which Claude analyzes jointly.